**Retries, backoff and circuit breaking in the Zoom plugin's fallback architecture**

The Zoom plugin (`partner-built/zoom-plugin` in the GitHub repository anthropics/knowledge-work-plugins) includes a reference on distributed meeting creation with fallbacks. Its TypeScript examples answer a failed Zoom API call with three small building blocks.

The first is a delay calculation, exponential backoff with jitter, where jitter means a small random addition to each wait:

```ts
function backoff(attempt: number, baseMs: number, maxMs: number) {
  const exp = Math.min(maxMs, baseMs * 2 ** attempt);
  const jitter = Math.floor(Math.random() * Math.min(250, exp / 4));
  return exp + jitter;
}
```

The doubling portion never exceeds `maxMs`. The random portion stays below 250 ms or a quarter of `exp`, whichever is smaller.

The second block, `retry<T>(fn, opts, isRetriable)`, is generic. Its `RetryOptions` hold `retries`, `baseMs` and `maxMs`, and it invokes `fn` at most `retries + 1` times, waiting `backoff(i, baseMs, maxMs)` between tries. An error for which `isRetriable(e)` returns false ends the loop at once, and whenever `retry` gives up it throws the last error it caught.

A circuit breaker, the third block, stops calls for a while after repeated failures. `CircuitBreaker` defaults to a `threshold` of 5 and a `coolDownMs` of 15,000. Each `recordFailure()` adds one to the count, and reaching the threshold sets `openUntil` to the current time plus the cool-down. `canCall()` is true only once `openUntil` is in the past, and `recordSuccess()` puts the count back to 0.

The worker `runCreateWorker(queue, deps, concurrency = 8)` uses the breaker and `backoff` together. It pulls `concurrency` jobs at a time and runs them in parallel. A job met by an open breaker goes back with `retryLater(job, 30_000)`. Otherwise the worker takes a rate-limiter token, creates the meeting, records success and acks. A failure is recorded on the breaker, and the job is requeued with `attempts + 1` after `backoff(job.attempts, 500, 60_000)`.